**The "Claude for personal use" collection on Claude Academy**

Claude Academy has a collection named "Claude for personal use." Its audience is the individual user, and its goal is to make Claude part of how that person thinks, learns, and gets things done, beginning with the very first conversation.

Five offerings make up the collection, and they sit in two parts.

The first part, "Start here," is concerned with using Claude. It contains Claude 101, Getting started with Claude, and Explore what Claude can do for you. Claude 101 teaches collaboration with Claude on work that matters to the learner, and it follows that collaboration all the way from the opening message to a result that is ready to be shared.

The second part, "Build your AI fluency," widens the subject from Claude to AI in general. It contains AI Fluency: Framework and foundations and AI capabilities and limitations. The first of these teaches a person to collaborate with AI in four ways at once: effectively, efficiently, ethically, and safely. It does so through a method called the 4D framework.

Read together, the two parts cover both the practice of working with Claude and the understanding of AI behind that practice. A learner who wants to bring a piece of work to completion with Claude looks under "Start here," while one who wants a framework for working with AI looks under "Build your AI fluency."